**How to install the Small Business plugin in Claude and run a first skill**

Check your plan first. The Small Business plugin requires Pro, Max, Ultra, Team or Enterprise. You can add it from Claude on the web or from the Claude desktop app.

**Install it**

1. Open Claude and select **Customize** in the left sidebar, then **Plugins**.
2. Open **Discover**.
3. Select **Small Business**, then **Add**.
4. Connect your tools when asked.

All of the plugin's skills are available after you add it. A skill is a set of instructions that Claude follows for a specific task.

**Tell it about your business**

The plugin's setup skill is `smb-onboard`. It asks about your business, helps you connect your tools, and saves your context so that every other skill in the plugin knows it. It works with all connectors, the links through which skills read from your tools.

**Run a skill**

There are two ways to start one:

- Type `/` in the chat bar and pick the skill from the list.
- Describe the job in plain English, and Claude picks the skill that fits.

For example, you can type `/` and choose `/monday-brief`, or you can write "give me one page to start the week" and let Claude choose. Whichever route you take, Claude follows the skill's instructions for that task.